**Q: What would I actually type to Claude once Rippit is added? Some sample requests would help.**

Rippit's listing on the Claude marketplace offers three example prompts. One works on support data: "Read every support ticket from last quarter and rank the product issues driving the most volume." Another starts from a file: "Upload this CSV of lost deals and tag each one by the reason the customer gave." The third sets two kinds of material side by side: "Compare competitor pricing pages with what customers say about price". All three are plain-language requests. Between them they show Rippit, a data platform for bulk AI analysis, being used for ranking, tagging and comparison.